**Two teams, two defaults: a case study in agent initiative**

Two teams built file-editing agents on the Claude API with Claude Sonnet 5.6. Both started from the same fact: Claude 4.6 and later models read wording precisely, so a request phrased "can you suggest some changes" sometimes yields advice with no edits.

The prototyping team wanted vague requests acted on. Its system prompt carries this block:

```text
<default_to_action>
By default, implement changes rather than only suggesting them. If the user's intent is
unclear, infer the most useful likely action and proceed, using tools to discover any
missing details instead of guessing. Try to infer the user's intent about whether a tool
call (e.g., file edit or read) is intended or not, and act accordingly.
</default_to_action>
```

The documentation team wanted writers to decide on every edit themselves, so it chose the opposite block:

```text
<do_not_act_before_instructions>
Do not jump into implementation or change files unless clearly instructed to make
changes. When the user's intent is ambiguous, default to providing information, doing
research, and providing recommendations rather than taking action. Only proceed with
edits, modifications, or implementations when the user explicitly requests them.
</do_not_act_before_instructions>
```

The first block resolves ambiguity toward the likely useful action, with tools filling gaps. The second resolves it toward information, research and recommendations.

Both agents run long sessions and need project facts refreshed, a practice called context hydration. Prefilling the last assistant turn with those facts is unavailable on Claude 4.6 and later models. A complex agentic system has two other openings. The prototyping team keeps the facts behind a tool and exposes it, or encourages its use, based on a heuristic such as the number of turns. The documentation team injects the facts during context compaction.